"Check availability before use" is a pattern that the Zoom plugin's Windows Meeting SDK guide lists as common across all controllers. It has two checks. The code first confirms that the controller pointer is non-null, then confirms that the feature itself is available. In the guide's recording example, `StartRawRecording()` runs only when `CanStartRawRecording()` returns `SDKERR_SUCCESS`.

```cpp
IMeetingRecordingController* ctrl = meetingService->GetMeetingRecordingController();
if (ctrl) {  // Controller exists
    SDKError canUse = ctrl->CanStartRawRecording();
    if (canUse == SDKERR_SUCCESS) {  // Feature available
        ctrl->StartRawRecording();
    }
}
```